**My plan is one Claude call per chart, then a final call to compare the two descriptions. Is there a shorter way in Python?**

Yes, a single request. Claude analyzes the images in a request jointly, which fits comparisons, questions about differences, and sequences like document pages. With the Python SDK, alternate labels and images in one `user` message and finish with the question. Here `image1_data` and `image2_data` are base64 PNG strings.

```python
client = anthropic.Anthropic()
message = client.messages.create(
    model="claude-opus-5-6",
    max_tokens=1024,
    messages=[
        {
            "role": "user",
            "content": [
                {"type": "text", "text": "Image 1:"},
                {"type": "image", "source": {"type": "base64", "media_type": "image/png", "data": image1_data}},
                {"type": "text", "text": "Image 2:"},
                {"type": "image", "source": {"type": "base64", "media_type": "image/png", "data": image2_data}},
                {"type": "text", "text": "How are these images different?"},
            ],
        }
    ],
)
print(message)
```